What goes inside the JWT, and how to find the client's JWKS URI in order to validate that JWT, were two questions deliberately left unanswered when JWT Assertions (RFC 7523) were encouraged for machine-to-machine authorization in the Model Context Protocol (MCP). The proposal that left them open was SEP-1046, dated 2025-07-23, which chose to wait until other RFCs able to define such profiles had matured. It noted that specifying them in future iterations would be beneficial. Any such later change would appear in the current MCP specification, not in this Final record.